**`anthropic-beta` on other platforms**

The `anthropic-beta` header carries beta names, which enable experimental Claude features, on these platforms just as it does on the Claude API:

* Claude Platform on AWS
* Claude Models on Google Cloud (Anthropic managed)
* Claude Models on Google Cloud (Google managed)
* Claude in Microsoft Foundry

A beta has the same name on every platform that accepts it. Acceptance varies, though: not every platform takes every beta.